**Q: Someone told me a low-value contract can still have to go up the chain under the commercial-legal plugin's setup. True?**

True. The practice profile of the commercial-legal plugin (Anthropic's claude-for-legal GitHub repository), the team document written by the cold-start interview, includes a list headed "Automatic escalations regardless of dollar value". Your team supplies the entries, and the template gives unlimited liability and unfavorable IP as examples.

That list sits under the profile's Escalation heading, which opens with a four-column table: who can approve, what they can approve without escalation, whom they escalate to, and by what channel. The template's rows run from a junior team member to you, from you to the general counsel (GC), and from the GC to a business owner. Any dollar thresholds you mentioned follow the table, and the automatic triggers come after them.